**How does Claude on Google Cloud know which of my customers an EFS request belongs to?**

You tell it on every request. Under Enterprise Frontier Safeguards (EFS, in beta) on Claude Models on Google Cloud (Google managed), each end customer has a user profile, and its ID, which starts with `uprof_`, travels in the `anthropic-user-profile-id` header. SDK users don't build that header by hand: the SDK sets it from a parameter, which in Python is `user_profile_id` on `client.messages.create`. One caution applies to platforms that forward their end customers' headers: overwrite `anthropic-user-profile-id` with the correct profile ID rather than passing along whatever value the customer sent.